One grading model, judging each attempt a single time, decided whether a Haiku attempt counted as a pass. That grader was Claude Sonnet 4.6, and it had to mark every checklist line as met, so the pass rates depend on it. Under that rule Claude Haiku 4.5 reached 63% on October 8, 2026, while Claude Haiku 5.5 reached 91% to 93% on October 8 and 9. The scores come from Anthropic's internal Claude Managed Agents task set, where 79 scripted tasks in eight areas each ran five times per model and the test itself answered the tool calls.